**Q: We use the Azure-hosted version of Microsoft Foundry, and I'd like Claude Opus 5.6 driving a browser through the TypeScript SDK toolset. Foundry is Foundry, right?**

The hosting matters here. Microsoft Foundry (hosted on Azure) supports the browser and computer use SDK toolsets on seven models, and Claude Opus 5.6 isn't one of them. Your options are Claude Opus 5.5, Claude Opus 5, Claude Opus 4.8, Claude Sonnet 5.6, Claude Sonnet 5.5, Claude Sonnet 5 and Claude Haiku 5.5, all in beta through the Messages API. No Claude Fable or Claude Mythos model is included either.

Microsoft Foundry (hosted on Anthropic) has a wider list of 14 models, also in beta. It adds Claude Opus 5.6, Claude Fable 5.2, 5.1 and 5, and Claude Mythos 5.2, 5.1 and 5.